The system prompt entry for an Agent Skill consists of its name and a description, loaded at startup on supported models such as `claude-opus-5-5`. The description covers both what the Skill does and when to use it. For the custom `pdf-processing` Skill the entry reads:

```
pdf-processing - Extract text and tables from PDF files, fill forms, merge documents. Use when working with PDF files or when the user mentions PDFs, forms, or document extraction.
```

The body of `SKILL.md` is not loaded at this point.